**New to this: should I call the Managed Agents events URLs directly from Python, or is there a helper?**

There are helpers, and they are the recommended choice. The Python SDK for Claude Managed Agents has two methods for receiving events: `client.beta.sessions.events.stream()` for the real-time Server-Sent Events stream, and `client.beta.sessions.events.list()` for the paginated event list. Both handle timeout and retry sanely.

A raw HTTP poll loop leaves that work to you, and it has a trap. Timeouts in `requests` and `httpx` are per-chunk read timeouts that reset whenever a byte arrives, so a trickling response can block indefinitely unless you build your own hard deadline.